Before linking Claude to Docusign and the department's document system, a contracts manager named Wen has two questions. Which files will Claude be able to see, and could an agreement go out for signature while he's only asking for a summary?

The link is made through a Claude connector, which gives Claude access to a tool the team already uses. Inside each connected tool, Claude works through Wen's own account, so its access matches his. A colleague who connects the same tool gives Claude that colleague's access instead.

For actions such as sending a document for signature, Claude asks for approval first, depending on the user's permission setting. Because the approval prompt depends on that setting, Wen should check his own rather than assume Claude will always ask.